# Troubleshooting entry: Claude Code on Linux cannot load a shared library

**Symptom.** After Claude Code is installed on Linux, an error appears about a missing shared library such as `ld-linux-x86-64.so.2` or `ld-linux-aarch64.so.1`:

```text
Error loading shared library ld-linux-x86-64.so.2: No such file or directory
```

**Likely cause.** Claude Code has separate Linux binary variants for two C libraries (libc), glibc and musl. The installer may have downloaded the variant that does not match the machine.

**Diagnosis.** Ask the system which libc it uses:

```bash
ldd --version 2>&1 | head -1
```

A line that mentions `GNU libc` or `GLIBC` identifies a glibc system. A line that mentions `musl` identifies a musl system.

**Fix when the system uses glibc but received the musl binary.** Remove the installation and reinstall. As another route, download the correct binary by hand, using the release manifest at this address, where `{VERSION}` stands for the Claude Code version:

```text
https://downloads.claude.ai/claude-code-releases/{VERSION}/manifest.json
```

Then file an issue at https://github.com/anthropics/claude-code/issues and attach the output of both of these commands:

```bash
ldd --version
ls /lib/libc.musl*
```

**Fix when the system uses musl but received the glibc binary.** Start by removing the existing installation. On Alpine Linux, install the packages named in Claude Code's Alpine Linux setup instructions before going further. Finish by running the install command again, which installs the musl binary.